To give a Claude Managed Agents session an instruction from PHP, wrap the words in a text block, place that block in the `content` of a `user.message` event, and put the event inside an array. That array becomes the `events:` argument, and the ID of the target session goes in front of it as the first argument. The call that accepts both is `send()` on `$client->beta->sessions->events`, part of the PHP SDK's beta interface.

```php
$message = [
    'type' => 'user.message',
    'content' => [['type' => 'text', 'text' => 'Summarize the repo README']],
];
$client->beta->sessions->events->send($session->id, events: [$message]);
```